Lucia, a platform lead, delivers her company's Claude rules centrally. She wants a remote dev box to turn away any session that starts without those rules.

For Claude Desktop SSH sessions, which run Claude Code on a remote machine, she can refuse sessions that don't load her server-managed settings. She sets two keys in each remote machine's managed settings, using its Claude Code mobile device management (MDM) policy if it has one, or else its managed settings file:

```json
{
  "forceRemoteSettingsRefresh": true,
  "allowedProviders": ["anthropic"]
}
```

The first key refuses a session when Claude Code can't fetch her settings, so any needed proxy must be set up first. The second refuses other providers. Both also apply to Claude Code run in a terminal there. Sessions can still start if they use credentials that don't fetch her settings. If these are the machine's first managed settings, limits from Desktop's own policies can stop applying unless `parentSettingsBehavior` is `"merge"`.